Staff at a theater-lighting rental house copy stock levels out of an internal system and paste them into claude.ai by hand. A developer has already wrapped that system in an MCP server, but it runs on the company's internal network.

A Claude Enterprise MCP tunnel fits this case. Setup has three parts:

1. Create a tunnel in claude.ai, which an Owner does.
2. Deploy the tunnel stack, which the engineer does.
3. Add the MCP servers as connectors.

Before starting, the developer checks the stock server against three requirements. It must use the Streamable HTTP transport, it must require OAuth, and it must fit the limits for MCP servers. A server that uses another transport, or that lets callers in without OAuth, has to be changed first.